**Will the order and shipment data change between eval runs of the single-agent-loop-kit support desk? I need before-and-after scores to be comparable.**

The data stays the same. The backend for the support-desk example in Anthropic's single-agent-loop-kit is `app/backend.py`, and it is both in memory and deterministic. As a result, every run sees the same orders, shipments and device logs for the fictional Tamberwick Home business. That suits the way the kit works, since it scores every change on the same eval before and after. When you compare two runs of the example, the backend data they worked against is identical.